Staring at two long gene lists, one for treated cells and one for controls, a cancer biologist named Rafael can recognize individual names but cannot see the larger story. He wants to know which biological processes set each group apart, and he wants a picture he can show his team.

Claude handles this when it is given differential expression datasets, meaning results on which genes differ between conditions. It examines the data and performs pathway enrichment analysis, which looks for pathways or gene sets enriched in a sample. It also creates visual representations of gene expression patterns, such as heatmaps, and identifies the key biological processes enriched in each condition.

Rafael uploads both lists as CSV or TSV files and asks Claude for a heatmap and for the pathways enriched in each group.